**What a stream listener sees as the spend cap takes effect**

A client listening to a Claude Managed Agents (beta) event stream first learns of a budget pause thread by thread, through `session.thread_status_idle` events carrying `stop_reason` `budget_reached`. Cumulative usage and list cost come next in `session.usage`. Workflow runs that are open and not yet idle each report `workflow_run.status_idle` as well. The event that always immediately follows the usage report is `session.status_idle`, whose stop reason is `budget_reached`.